**Q: My headcount recon from Claude Cowork is accurate, but leadership shrugs at counts, and I keep re-investigating items I saw last month. Any follow-ups worth adding?**

Two additions address those problems. A "break" here is a difference between the roster, the plan and payroll. For leadership, ask for cost impact:

```
Show the loaded-cost impact of each break
```

That turns a count into a number leadership reacts to. For the repeat work, ask what changed by adding:

```
compare to last month's recon and highlight new breaks
```

With that line, you chase only what moved since the previous reconciliation. Both build on the base request to reconcile the Workday roster, headcount plan and general ledger payroll by cost center and employee ID.